**Four leading spaces on both sides of an edit**

A `for` loop inside the `get_primes` function of `primes.py` lacks its colon. In the example fix, `claude-opus-5-6` quotes the broken line with its indentation, `"    for num in range(2, limit + 1)"`, and offers `"    for num in range(2, limit + 1):"` as the replacement. The first string must match the file exactly, whitespace included. Carrying out the change and reporting the outcome falls to the application. The two values are `old_str` and `new_str` of the `str_replace` command in the Claude API text editor tool.